The legal-clinic cold-start-interview skill in Anthropic's claude-for-legal repository describes law school clinics as "structurally capacity-constrained." In its account, a supervising professor manages 5–10 students, each carries a handful of cases while juggling classes, and the whole workforce turns over every semester. The skill states that the plugin's job is to cut the time cost of work around the lawyering, namely intake write-up, first drafts, research starting points and status updates, so the same students and professor serve more clients and students spend more time on analysis and strategy.